The skill-development skill in Anthropic's plugin-dev toolkit tells authors of Claude Code plugin skills to avoid duplication: a piece of information should live either in `SKILL.md` or in references files, not in both. References files are preferred for detailed information unless it is truly core to the skill. Under this rule, `SKILL.md` keeps only essential procedural instructions and workflow guidance, while detailed reference material, schemas and examples move to references files. The stated aim is information that stays discoverable without hogging the context window.